**Briefing note: Anthropic's Privacy Policy updates of December 2024 and February 2025**

This note sorts two consecutive updates to Anthropic's Privacy Policy by the type of edit made.

| Effective date | Type | What Anthropic did |
|---|---|---|
| December 17, 2024 | Better examples | Gave more relevant examples of when it acts as a data processor, processing personal data on behalf of commercial users |
| December 17, 2024 | Updated wording | Reflected the variety of ways to interact with Claude, such as dictation |
| December 17, 2024 | Clarification | Addressed potential ambiguity in Section 10 (Legal Bases for Processing) |
| December 17, 2024 | Reorganization | Rearranged some parts for easier reading |
| December 17, 2024 | Expansion | Extended what was then Section 12 (Supplemental Disclosures for Residents of Brazil) |
| February 19, 2025 | Minor clarification | Explained how users can use the services, including optional features |

The Section 10 clarifications were non-substantive, and no change in Anthropic's data processing activities lay behind them. The reorganization did not alter the substance of any disclosure.

For residents of Brazil, the expanded text reflected Anthropic's use of Standard Contractual Clauses (SCCs) for international data transfers outside of Brazil.

December's update also introduced a separate document, the Notice on Model Training, which was renamed the Non-User Privacy Policy in 2025. It explained how Anthropic's large language models are trained and how personal data from third-party sources may be used in that process. People who are not registered users were covered too: the notice described how their personal data may incidentally be processed and what privacy rights they may have.

February's update was smaller. The optional features it named were integrating with other applications and sharing content with others.